**Q: Shopping agent and merchant agent get the same list of gates in the scaffold plan, correct?**

Not quite. The plan that `/scaffold-commerce-agent` plays back, in the commerce-builder Claude Code plugin from `anthropics/commerce-agents`, lists four gates for any commerce agent: fencing, provenance, caps and the prompt-stability test. A merchant agent adds three more items: guardrails, host approval and the approval surface. The merchant agent serves an operator, and each of its writes is a staged change that the host applies. The approval surface is where such a change gets approved, such as a portal button, a console prompt or a review queue. With `require_host_approval=True`, `apply_change` succeeds only for a change that the surface marked approved.